Kwame teaches an evening workshop on deploying agents and needs to tell attendees which scripts to run, and what each is for, without reading through every file.

The Kubernetes hosting example for the Claude Agent SDK, in Anthropic's claude-cookbooks repository, keeps three scripts at the top of its `kubernetes/` directory:

```
├── kind-quickstart.sh         # local end-to-end on kind
├── teardown.sh
├── generate-certs.sh          # self-signed CA + proxy cert for egress-proxy
```

`kind-quickstart.sh` performs the local end-to-end run on kind, so attendees begin there. `teardown.sh` deletes the kind cluster and removes `certs/` when the class ends. `generate-certs.sh` creates a self-signed CA and a proxy certificate for the egress proxy, the component through which agent pods reach `api.anthropic.com`. The proxy needs a certificate because it terminates TLS from the agent. Attendees who later deploy to their own cluster run `./generate-certs.sh` directly, before creating the `egress-proxy-tls` secret.